**Merging score tables that were graded differently**

For an architecture firm's proposal-drafting tool, a developer pastes GDPval numbers from two places into one ranked list: published results, and Anthropic's "Optimizing for cost and intelligence" guide. The order looks odd.

The two sets may not share a scale. GDPval grades knowledge-work deliverables against task rubrics, and in Anthropic's run a Claude model did the grading. Absolute scores may therefore differ from published GDPval results. The run took place on August 2, 2026, and covered 210 tasks of the released gold set, with one attempt per task.

The developer should keep the lists apart and use Anthropic's figures to compare Claude configurations within that run. For example, `medium` effort on Claude Fable 5 matched the default's accuracy there at lower cost. A test on the firm's own proposals then confirms whether the choice holds.